In Anthropic's slack-gif-creator skill, `save()` on a `GIFBuilder` (the utility that assembles frames and optimizes them for Slack) writes the finished GIF. Maximum optimization for an emoji GIF combines three arguments in one call: a 48-color palette, emoji mode and duplicate removal.

```python
builder.save(
    'emoji.gif',
    num_colors=48,
    optimize_for_emoji=True,
    remove_duplicates=True
)
```

The skill intends such size reductions only for cases where a smaller file has been requested.